Suppose a diff of two captured Claude API requests shows no edits, although the media bytes behind a URL in the history have changed. The diff cannot see that, and it is equally blind to request parts the capture omitted. Conversely, some differences it reports are ones the API accepts. For these reasons, a verdict on preserved thinking (the check that earlier `thinking` blocks are still valid for the conversation sent) rests on what the API returns, with the client-side diff treated as fallible.